**How an MCP server reports malformed JSON, a bad schema or its own failure**

Suppose a Model Context Protocol (MCP) client retries a `tools/call` with the input that the server requested, but the JSON is malformed or the schema is invalid. Or suppose the server hits an internal error. The recommended reply (a SHOULD in specification version 2026-07-28) is a JSON-RPC error response containing a message and an error code that suit the failure. The Multi Round-Trip Requests (MRTR) pattern, under which servers collect extra input through client retries, groups these three situations as protocol errors.